On Tuesday, an admin at a fleet-telematics company enabled a federation rule in another workspace without touching Terraform. On Wednesday the pipeline ran `terraform apply` for an unrelated change. On Thursday the platform engineer went looking for outside edits and saw no sign of the admin's.

A federation rule is a Claude Platform resource that can target a service account. With the Anthropic Terraform provider (`anthropics/anthropic`), this command shows a rule that someone enabled in another workspace:

```bash
terraform plan -refresh-only
```

It shows the change only if no `terraform apply` has run since the change was made, so Wednesday's apply closed that window. The engineer puts the command on a schedule, together with plain `terraform plan`, which catches drift, meaning changes made outside Terraform.